Google's Gmail and Drive MCP servers can sit behind an organization's own gateway in Claude Desktop on 3P and still receive files from Claude. The condition is that the gateway passes on the names and descriptions of Google's tools. Sending files to these servers comes from the managed configuration key `mcpFileUploadsEnabled`, set to `true`, in Claude Desktop 20.10192.0 or later, with the server listed in `managedMcpServers`.